**Glossary for the Claude Platform OAuth approval flow (beta)**

These terms describe how an app asks a customer to approve a connection. Sign-in requests have an additional reference, "Sign-in scopes, tokens, and claims", and that reference wins wherever its rules differ from the ones below.

**Pushed authorization request (PAR).** The opening step of the flow. The app's back end sends every authorization parameter, together with its client authentication, in a `POST` to `https://auth.claude.com/v1/oauth/par`. A successful call returns HTTP 201.

**`request_uri`.** One of the two values in the PAR response; the other is `expires_in`. The app hands `request_uri` to the browser in place of the full parameter list.

**Authorization endpoint.** The approval page, at `https://auth.claude.com/oauth/authorize`. The browser arrives there with exactly two parameters, `client_id` and `request_uri`.

**`code_verifier`.** The PKCE value from which the challenge is derived. It is 43 to 128 characters long.

**`code_challenge`.** The value `BASE64URL(SHA256(code_verifier))`, written without padding and sent in the PAR request.

**`state`.** A random, single-use value of up to 2,048 characters. The app sends it in the PAR request and compares it with the copy that comes back.

**`redirect_uri`.** The address that receives the browser after approval. It must match a registered redirect URI exactly, and it has the same 2,048-character limit as `state`.

**Callback.** The redirect that follows approval, which carries `code`, `state` and `iss` as query parameters. The `iss` value must be present and equal to `https://identity.anthropic.com/users`, even though that host is not `auth.claude.com`.

**Authorization code.** The `code` from the callback, which the app exchanges at the token endpoint, `https://auth.claude.com/v1/oauth/token`.